`ListAccountCost` is the AWS IAM action for the cost route of the Usage and Cost Analytics API on Claude Platform on AWS, and `ListAccountUsage` is its counterpart for the usage route:

```text
GET /v1/organizations/analytics/cost    ListAccountCost
GET /v1/organizations/analytics/usage   ListAccountUsage
```

Since each route has an action of its own, a policy can grant cost access, usage access or both. AWS CloudTrail logs requests to either route with the Data event type.